`tools: Read, Grep, Glob` in a custom Claude Code subagent's frontmatter makes it a reviewer that can't edit anything. Claude Code enforces that limit, so it isn't merely a request in a prompt. Custom subagents are helpers defined in `.claude/agents/`, and this one is `.claude/agents/reviewer.md`:

```markdown
---
name: reviewer
description: Reviews changed files against the spec they were built from. Use after implementing a feature, before opening the PR.
tools: Read, Grep, Glob
---
You're reviewing code you didn't write. Compare the changed files against the spec you're given,
check that every requirement is implemented and the listed edge cases have tests,
and report only the gaps that affect correctness. Skip style.
```

Prompt `have the reviewer compare the rate limiter against SPEC.md`, and the gaps return to your session for Claude to fix.